Users want a product that works 100% of the time, and solving problems reliably is an engineer's main job. Letting Claude plan its own use of tools, the agent pattern, is technically interesting, but it should be reserved for cases that truly require it. Wherever possible, the general recommendation is to build Claude applications from predefined series of calls, known as workflows.